An indie game developer uses the Claude API to draft dialogue for side characters. She pasted her API key directly into a Python file at first, then moved it to her terminal environment. The next morning, in a fresh terminal, the key was missing.

The environment variable for a Claude API key is `ANTHROPIC_API_KEY`:

```bash
export ANTHROPIC_API_KEY="sk-ant-..."
```

Both the Anthropic SDK and the `ant` command-line tool read this variable automatically, so the key doesn't have to appear in her code. With the Python SDK, `client = anthropic.Anthropic()` takes no key argument.

The `export` command sets the key for the current shell session only, which is why her new terminal didn't have it. She can run the command again in each session or set the variable for every new shell.